**So once BlackRock Advisor Center finishes its analysis in Claude, it tells me what to buy and puts in the orders, correct?**

That is mistaken on both counts. The BlackRock Advisor Center listing in the Claude marketplace states of the connector: "It does not provide investment advice, recommend or place trades." The listing describes all analysis as advisor driven and divides the work in two. The advisor brings the questions and the client context, and the connector provides what the listing calls "objective portfolio insights and analytics." An advisor can ask it to show the impact on risk and cost of replacing a fund, but it will neither recommend that trade nor place it.